During a busy rollout week, a tooling developer runs a multi-page read of undecided connector asks while two owners work through the same queue in claude.ai. His output contains one connector twice, and another that he expected never turns up.

This is expected of List Connector Requests (`GET /v1/organizations/connector_requests`), part of the Connectors API (beta, Claude Enterprise organizations only, header `anthropic-beta: ce-connectors-2026-09-16`). A Connector Request gathers members' asks for one connector, and the endpoint's filters apply again on every page instead of freezing a snapshot. A Connector Request that is decided while he pages through `status[]=pending` drops out of later pages. One that a member asks for again during paging can appear twice or be skipped.

He can remove duplicates by `directory_connector.id`, the value that identifies a Connector Request, and should not treat a single paged run as exact while decisions and new asks are arriving.